**Productive on the Claude Marketplace**

Productive is one of the connectors listed on the Claude marketplace, at claude.com/marketplace/plugins/productive-io. Its one-line summary reads: "Run projects, tasks, time tracking, budgets, and invoicing in your Productive workspace, straight from chat."

The listing describes Productive itself as an agency management platform. By that description, the platform connects six kinds of agency work in one place: sales, projects, resourcing, time tracking, budgeting and invoicing.

The connector is the link between that platform and a conversation with Claude. According to the listing, it gives Claude secure access to the user's Productive workspace so that the user can get answers and get work done without switching tabs. Four sample requests illustrate the range: asking about open tasks, logging time against a project, checking where a budget stands, and drafting a page. Two of these retrieve information, and two add something to the workspace.

The listing makes two further claims about how Claude operates through the connector. The first concerns the data: Claude works with the user's live Productive data. The second concerns authority: Claude respects the same permissions that the user has in the Productive app. A person's existing rights in Productive therefore carry over to the work done from chat.